**Q: New to MCP governance here. What is the twelve-month deprecation window supposed to give everyone time to do?**

It covers two stages of migration. The Model Context Protocol maintainers discussed six-month release cycles at their NYC meeting on March 31, 2026, and the minimum window in SEP-2596 (the feature lifecycle policy created 2026-04-17) spans at least two of those cycles. One cycle lets SDK maintainers ship migration support. The other allows for downstream adoption. The window is counted from the release of the specification revision in which the deprecation takes effect, and because twelve months is only the minimum, Core Maintainers may keep a feature Deprecated for longer.